Proposals at a furniture maker arrive in every shape: one is a paragraph, another is a transcript of a long chat with Claude. A team lead has been pasting a list of headings into messages so that colleagues can copy it by hand.

The AI-native SDLC playbook from Anthropic handles this with an organizational template. Once brainstorming has made an idea concrete, the originator asks Claude to write the result as intent.md, a Markdown proto-spec, using that template. It can cover the problem, proposed outcome, affected users and systems, constraints, and open questions.

The template can be encoded as a skill, which is how the playbook captures repeat processes. A technical team member sets up the skill, and a lead signs it off. At the furniture maker, an engineer would encode the headings as a skill, and the team lead would approve it.